**How to build a terminal assistant that prints Claude's reply live (Python SDK)**

These steps produce a small script that shows a Claude API response token by token, reports its output size, and explains failures to the user. The variable `client` is a Claude API Python SDK client.

1. Open the request with `client.messages.stream()` and iterate over `stream.text_stream`, which yields text pieces as they are generated.
2. Print each piece with `end=""` and `flush=True`. Flushing makes every token show on screen immediately.
3. After the loop, but before leaving the `with` block, call `stream.get_final_message()` to obtain the complete message. Its `usage.output_tokens` field holds the output token count. At the event level, usage travels in the `message_delta` event together with `stop_reason`, but the final message is the simpler place to read it.
4. Put the entire `with` block inside `try`, so that failures while opening the stream and while reading it are both caught. List the handlers in this order: `anthropic.APIConnectionError` for a lost connection, `anthropic.RateLimitError` for rate limiting, and `anthropic.APIStatusError` for other API errors.

```python
import anthropic

question = input("> ")
try:
    with client.messages.stream(
        model="claude-opus-5-6",
        max_tokens=64000,
        messages=[{"role": "user", "content": question}]
    ) as stream:
        for text in stream.text_stream:
            print(text, end="", flush=True)

        final_message = stream.get_final_message()
        print(f"\n\nTokens used: {final_message.usage.output_tokens}")
except anthropic.APIConnectionError:
    print("\nConnection lost. Please retry.")
except anthropic.RateLimitError:
    print("\nRate limited. Please wait and retry.")
except anthropic.APIStatusError as e:
    print(f"\nAPI error: {e.status_code}")
```

The last handler reads the status from `e.status_code`, which tells the user which API error occurred.